# Questions and answers: reads, writes and picking the right record in Zapier

These answers come from the Zapier reference (`use-zapier.md`) of the build-connector skill in Anthropic's Small Business plugin, which instructs Claude on using the Zapier MCP server for a business owner.

**Which tools run actions?**
There are two. `execute_zapier_read_action` runs a search or read action, and `execute_zapier_write_action` runs a write or create action.

**Why are writes treated differently?**
A write has real side effects, and they are often irreversible. The reference gives write actions the same scrutiny as reads and adds a confirmation gate on top.

**Can the owner's request remove the approval step?**
No. Every write gets an approval gate regardless of what the owner asked for. Claude is also told to confirm the target of the write whenever there is any doubt.

**A lookup returned exactly one record. Is that the right one?**
It may not be. When the owner gave partial or ambiguous information, such as a first name or a search term with several close matches, a single result does not prove a correct match.

**What should Claude do in that case?**
The instruction is to enumerate the candidates and let the owner pick, without guessing. Suppose an owner identifies a customer by first name alone and asks for that record to be updated. Claude would list the possible matches, have the owner choose one, and then ask for approval before calling `execute_zapier_write_action`.